File transfers is a beta feature of Claude that sends files to connected apps and saves files from them. It doesn't extend to custom connectors, which are the connections a user or organization sets up between Claude and a remote MCP (Model Context Protocol) server. With a custom connector, Claude can't use file transfers in either direction.